`AnthropicAWS` is the SDK client for Claude Platform on AWS, and it is in beta. Other SDK languages name it as follows:

- TypeScript: `AnthropicAws`
- C#: `AnthropicAwsClient`
- Go: `anthropicaws.NewClient()`
- Java: `AwsBackend`
- PHP: `Anthropic\Aws\Client`
- Ruby: `Anthropic::AWSClient`
- Rust: `aws::Client`

Amazon Bedrock has different clients: `AnthropicBedrockMantle` for `bedrock-mantle`, and `AnthropicBedrock` or the Bedrock SDK for `bedrock-runtime`.